Six trial protocols sit open on a medical writer's screen, each running long, and he is unsure which parts are worth borrowing ideas from for an asthma study. The clinical-trial-protocol skill in Anthropic's anthropics/healthcare repository gives Claude a fixed list for this job. In the skill's research step, published protocols retrieved through the ClinicalTrials.gov MCP Server are mined for six things: the protocol's structure, its endpoint definitions, how inclusion and exclusion criteria are structured, the statistical analysis plan, the visit schedule and the safety monitoring. The research step exists to inform the development of a new protocol, so these are the pieces Claude carries forward. The writer should keep in mind that the skill produces preliminary protocols only, which do not constitute FDA or IRB determination or approval.